**Q: Am I right that I can leave the port and language settings unset when using the Zoom plugin's scribe skill?**

Yes, both are optional. In the partner-built Zoom plugin in Anthropic's knowledge-work-plugins repository, the scribe skill's environment-variable reference groups them as common app variables and marks each one as not required:

| Variable | Required | Description |
|---|---|---|
| `PORT` | No | Local server port |
| `LANGUAGE` | No | Default language code such as `en-US` |

`PORT` sets the port for the local server. `LANGUAGE` sets the default language as a code, and `en-US` is the example given. These two differ from `ZOOM_API_KEY` and `ZOOM_API_SECRET`, which the same reference marks as required for JWT authentication.